If a Claude Platform workspace uses Anthropic-managed storage, Anthropic holds encrypted copies of the prompts and responses from that workspace. Encryption doesn't alter who is storing them, so such a workspace falls outside the Zero Data Retention offering for Claude's most capable models. Getting onto that offering takes a storage bucket that your organization owns, which is a requirement of Enterprise Frontier Safeguards (EFS), currently in beta.